The Candid connector, which links Claude to Candid's data on nonprofits and foundations, has three privacy and data usage properties. It accesses publicly available nonprofit information only. It shares no personal user data with Candid. It uses search queries only to retrieve relevant results. The connector is currently in beta and is available to all paid Claude plan users.